Three groups of sub-transactions are missing from a TRES Finance rollup rule's preview count: those in the current incomplete period, those in the unsynced/buffer tail, and those already rolled up. The number is therefore a measure of the rule's next run rather than a tally of everything it has ever matched. That is how the tres-rollup-review skill, from the TRES Finance plugin for Claude Code, explains the result of the `subTransactionRollupRulePreview` query.